The S&P Global funding-digest skill triages its seed companies, the starting names for a sector, right after pre-validating them:

```
get_info_from_identifiers(identifiers=[all_seeds_for_this_sector])
```

Results fall into two buckets. Companies that resolve with `status` equal to "Operating" move on to competitor expansion. Names that are unresolved or belong to subsidiaries are retried with an alias or legal name from the seeds file, `references/sector-seeds.md`. Subsidiaries are noted for context but left out of funding queries.